Both `remote_sessions_not_enabled` and a stubborn `503` can signal an organization-level limit on Bundle changes in the Claude Tag API (beta, Claude Enterprise organizations only). The `403` code means that the organization isn't enabled to run Claude's sessions in the cloud. The `503` comes back every time for an organization that stores data outside the US. Each condition blocks the same operations on a Claude Tag Bundle: adding repositories or plugins, and adding or updating credentials or domain entries. The Anthropic account team is the contact in both cases.